**Q: I've searched for the Discord channel of the MCP Infrastructure working group and come up empty. What's it called, and who runs the group?**

The Infrastructure working group of the Model Context Protocol (MCP) has no Discord channel listed yet, so there is no channel name to give you. The group itself is active. Its leads are David Soria Parra, Den Delimarsky, and Sambhav Kothari. Its focus is shared project infrastructure, along with automation that makes routine administration self-service. Infrastructure is not alone in lacking a listed channel: the Interceptors working group and the Tasks and Events working group are in the same position.